**`"drop_block"` when proving that a prefix check test can fail**

Setting `prefix_mismatch_behavior` to `"drop_block"` makes the Claude API response list every invalid thinking block, where an error would stop at the first. That suits the opening step of testing for prefix check failures, which occur when content before a thinking block has changed. Run a session through your own code on a preserved-thinking model such as `claude-opus-5-5`, make Claude think, and alter something deliberately. Send the beta header `anthropic-beta: thinking-binding-controls-2026-08-01` along with:

```json
{
  "thinking": {
    "type": "adaptive",
    "block_binding": {
      "prefix_mismatch_behavior": "drop_block"
    }
  }
}
```